# Questions about getting Claude Code's Bash sandbox to start

**What does the sandbox do once it runs?**
With Bash sandboxing turned on, Claude Code places Claude's shell commands in a sandbox. It limits the locations those commands can write to and the websites or servers, called hosts, that they can contact.

**How can I tell that it isn't running?**
Two signs point to it: `/sandbox` displays nothing but the **Dependencies** tab, or `/status` includes `Sandbox not running`. In either case, fix the reason first and then restart.

**Claude Code says `Sandboxing needs WSL2`. What now?**
Move to WSL2. The message `Sandboxing requires WSL2` has the same fix.

**What clears `Sandboxing is disabled for the rest of this session`?**
A restart of Claude Code.

**My company requires Bash sandboxing. Where do my fixes belong?**
Save them in `~/.claude/settings.json`. When an organization requires Bash sandboxing, Claude Code can ignore what you save in a project's `.claude` settings files, so a fix placed there may have no effect.

**What if the setting I need is locked?**
Managed settings can lock a setting. Changing a locked one is a job for an admin, who edits managed settings.